Kwame runs infrastructure alone for a small accounting practice. He wants Terraform to look up a skill that the practice wrote itself, leaving out the ones that Anthropic created, and he doesn't have the skill's identifier in front of him.

The `anthropic_beta_skill` data source in the Anthropic Terraform provider (public beta) has an optional `find_one_by` argument with a nested schema. That schema holds a single optional attribute, `source`, a String that filters skills by where they come from. When it is provided, only skills from the specified source are returned. The value `"custom"` returns only user-created skills, and `"anthropic"` returns only Anthropic-created skills.

```hcl
data "anthropic_beta_skill" "ours" {
  find_one_by = {
    source = "custom"
  }
}
```

Had Kwame wanted a skill created by Anthropic, he would have written `source = "anthropic"` in the same place.